**Choosing between models using your own work**

Two senior developers at a media company disagree about which model and agent setup suits their codebase. Their manager wants evidence drawn from the team's real tasks, and she also wants to see what each option costs.

Warp offers this under the heading "Benchmark and evaluate agents" in its Claude Marketplace listing. Warp is an open platform for cloud software factories, in which specialized agents automate engineering workflows. The listing says teams can do three things: test agents on their own tasks, compare models and harnesses (a harness is the software that runs an agent), and measure cost, quality and performance.

In this team's case, the developers would test agents on tasks of their own, compare the candidate models and harnesses, and read the results on those three measures. Warp also says that teams can use any model or harness on its platform.